# Operations Timeline: Claude Platform Access and Limits, June 15 to July 1, 2026

Four changes in this period affected which models an organization can reach, how much traffic it can send, and where it manages tunnels. Each entry states whether work is needed.

**June 15: two models retired. Action required.** Claude Sonnet 4 (`claude-sonnet-4-20250514`) and Claude Opus 4 (`claude-opus-4-20250514`) stopped serving on the Claude API, where any request to either now errors. Anthropic recommends Claude Sonnet 4.6 in place of the former and Claude Opus 4.8 in place of the latter. The External Researcher Access Program is the route for researchers to request continued access.

**June 22: MCP tunnels management moved. Plan a migration.** For this research preview feature, the management API left `/v1/organizations/tunnels` on the Admin API for `/v1/tunnels` on the Claude API. Calls to the new location use the header `anthropic-beta: mcp-tunnels-2026-06-22` and the WIF scope `workspace:manage_tunnels`. The older path stays reachable for a migration window, so scripts did not break on the day of the move.

**June 26: rate limits raised. No action required.** Usage tiers were consolidated into Start, Build and Scale. Most organizations moved to a higher tier, and none ended up with lower limits than before. Claude Sonnet and Claude Haiku rate limits were brought level with Claude Opus at each tier. An organization's tier and current limits appear in the Claude Console at platform.claude.com/settings/limits.

**July 1: model access restored.** Anthropic brought back access to Claude Fable 5 and Claude Mythos 5, the two models launched on June 9, 2026, and published a statement at anthropic.com/news/redeploying-fable-5.